The person who administers her company's TRES Finance account wants to switch off a platform the team has stopped using and to see how pricing is currently configured. Working in Claude Code, she can do both with `tres-settings-management`, a skill in the TRES Finance plugin.

This skill views and modifies two groups of configuration, Organization Settings and Platform Settings, through the TRES MCP GraphQL API, which the plugin reaches with its bundled connector. What it covers includes feature flags, balance diff, commit strategy, cost basis strategy, ERP, pricing, sync boundaries, enabling or disabling platforms, and other config. Since it both reads and writes, she can inspect the pricing configuration and then disable the unused platform with the same skill.